**Q: I handle capacity planning, not code. Engineering says that moving from Claude Opus 4.8 to Claude Fable 5.2 is just a model ID change. Anything I should flag on my side?**

Flag Priority Tier. It's supported on Claude Opus 4.8 and unsupported on Claude Fable 5.2. If your organization holds a Priority Tier commitment, don't count on it for the traffic you move: capacity for Claude Fable 5.2 has to be planned separately.

While you're at it, have someone check your organization's rate limits for Claude Fable 5.2 before production traffic shifts, and re-baseline cost and latency. An organization with no Priority Tier commitment has nothing to do for the Priority Tier change itself, though the rate-limit check still belongs in the plan.